A DevOps contractor's nightly job sends several Workspace settings in one call to the Claude API. One night the call fails with HTTP 409, and her job assumes that nothing was applied. That assumption is unsafe.

The beta Update Workspace endpoint (`POST /v1/organizations/workspaces/{workspace_id}`) returned `workspace_changed_concurrently` as the value of `error.details.error_code`. Another request changed the Workspace, so her request left one setting as it is: the setting named in `field`. Other changes from the same request may be in place, and the error's `message` says which ones.

Her job should record both `field` and `message`, read the Workspace to get its current state, and send the request again only if the change is still wanted.